An Experimental extension to the Model Context Protocol (MCP) carries no compatibility promise from one revision to the next: two revisions of it need not work together. For that reason, anyone implementing such an extension should pin to a specific tag or commit of its repository. The work is also subject to oversight by the MCP Core Maintainers, whose powers over experimental extensions include archiving them or removing them.